Node.js 22.13 or newer is the better choice for anyone who can install it, because it has a more complete permission model, while Node.js 18 is the oldest version that works. Whichever version is used must be reachable on the `PATH`. The operating system has to be Linux or Windows, which leaves out macOS, where the `claude-security` command does not run, and WSL 2, which is unsupported. These conditions apply to `claude-security --tui`, the full-screen scan view of the Claude Security plugin for Claude Code.